`prompt_cache.misses` in Claude Code's status line JSON (v2.1.251 or later) counts requests that re-processed content the cache already held. A request qualifies when the re-processed amount is more than 5% and at least 2,000 tokens of what it could have read from cache, and no compaction or tool-result clearing explains the shortfall in cache reads. Rebuilds that followed a compaction or a clearing of old tool results go into `prompt_cache.expected_rebuilds`.